The Cowork side panel, which runs the Claude in Chrome side panel as a Claude Cowork session, appears automatically for an Enterprise organization that already uses the extension. The trigger is an owner enabling Cowork in the cloud in Organization settings > Cowork. Users don't need to reinstall anything to get it.